**Eight thousand annotated chess games**

The makers of a chess-coaching app own a large archive of move-by-move commentary and want a language model to comment the same way. Nearly all of it was written for tournament players, while most of the app's users are beginners.

Training a pretrained model further on such an archive is called fine-tuning. It is useful for adapting a model to a specific domain, task or writing style, because the model begins to represent and mimic the patterns and characteristics of the added data. That same mimicry is the reason for caution. The team has to examine the data and consider how it could affect the model's performance and biases, including the archive's lean toward expert readers.

For Claude there is a further limit: the Claude API does not currently offer fine-tuning, and interested teams should ask their Anthropic contact.